**I capped a workspace's spending in the Claude Console. Did that take care of its rate limits as well?**

Treat them as two jobs. The Claude Console sets a workspace's spend limits and its rate limits on different pages, so finishing the spend page doesn't mean you've configured rate limits. If you want both kinds of limit on a workspace, say a staging workspace that should neither run up costs nor send too much traffic, visit each page in turn. A setup checklist for new workspaces works best with one line for spend limits and a separate line for rate limits.